A desktop publishing specialist who lays out research notes has to plan the graphics for the middle of an earnings update before the text arrives. He needs to know how many to prepare and what each should plot.

The report template in the earnings-analysis skill, part of the earnings-reviewer plugin in Anthropic's anthropics/financial-services repository, calls for 2-3 embedded charts on pages 2-3, the Detailed Results Analysis. These are Chart 1, quarterly revenue progression; Chart 2, quarterly EPS progression; and Chart 3, margin trends.

It calls for another 2-3 charts on pages 4-5, Key Metrics & Guidance. These are Chart 4, key metrics trends; Chart 5, a guidance vs. Street comparison that sets management's forecast against analyst estimates; and Chart 6, revenue by segment or geography. Pages 2-5 together carry four to six charts.